`updateExistingFiat` is the optional Boolean on the TRES Finance `bulkFiatEdit` mutation, which the tres-cost-basis skill for Claude Code uses to override an asset's fiat prices across a date range. Its default is `false`, which only fills in fiat values that are missing. Setting it to `true` overwrites all fiat values in the range. These variables use the default behavior:

```json
{
  "assetClassId": 42,
  "currency": "USD",
  "startDate": "2024-01-01",
  "endDate": "2024-01-31",
  "unitPrice": 1.0,
  "updateExistingFiat": false
}
```